A fitness-coaching app on Claude Haiku 5.5 saves chats between sessions. A nightly job prunes expired one-turn nudges from the stored history and updates the wording of others to match the latest copy. Resumed chats then fail with 400 errors.

Those nudges are turn-scoped system messages, sent with `clear_at: "next_user_message"` and the beta header `mid-conversation-system-clear-at-2026-08-21`. The Claude API clears each one at the next user message, so Claude stops reading it, but the message has to stay in `messages` exactly as sent. Claude Haiku 5.5 has preserved thinking: deleting or rewording a reminder, cleared or not, invalidates the thinking after it, and the request fails the prefix check.

The job should leave old reminders alone and use new wording only in new ones. A single exception applies: a reminder holding something that must be removed, such as a secret or personal data, gets removed even though thinking is lost.